**Architect versus builder in the Timebase Atlas plugin: what's the split?**

One designs and the other executes. In the Timebase Atlas plugin on the Claude marketplace, `architect` designs a domain ontology or a shared library, starting from a confirmed domain summary or brief. While designing, it inspects existing domains and libraries over the Atlas MCP tools and reuses library vocabulary. The `builder` component takes an approved ontology or library plan and carries it out over the Atlas MCP write tools. It creates the domain or library, adds imports, and defines entity types, enumerations, properties and data types.